**Q: I've been handed the job of rolling out unified Claude at our company and I'm not sure where to begin. Is there a suggested order?**

The recommended rollout of the unified Claude experience (Chat and Cowork unified, for Claude Enterprise) has three steps.

1. **Review.** Share it with IT, security, and procurement. The review covers two components: Claude chat and Cowork in the cloud.
2. **Pilot.** Check your egress, connector, sharing, and Computer access settings, then try it in a sandbox organization or with one role.
3. **Expand.** Monitor usage and feedback for two to four weeks, then add members in waves.

Keep timing in mind, because it turns on by default on the date in your general availability email unless you select Keep disabled in Organization settings > Capabilities.